Auto-import picked a class called `JsonValue` from an unrelated library already on the classpath of a weather-alert service. Now the Java code that passes JSON data to the Claude SDK reports incompatible types, although the short name looks right.

The Claude API Java SDK ships its own JSON classes, and they are in `com.anthropic.core`. That package provides three of them: `JsonValue`, `JsonField` and `JsonSchemaLocalValidation`. They are not among the message types in `com.anthropic.models.messages` or `com.anthropic.models.beta.messages`, so looking there turns up nothing.

The developer replaces the stray import with the SDK's version and adds the other two where the service refers to them:

```java
import com.anthropic.core.JsonField;
import com.anthropic.core.JsonSchemaLocalValidation;
import com.anthropic.core.JsonValue;
```

`StreamResponse` falls under the same prefix but sits one level lower, at `com.anthropic.core.http.StreamResponse`.